**How can I see what's inside a Claude Code plugin and how many tokens it will cost me?**

Run the details command with the plugin's name:

```
claude plugin details <name>
```

Claude Code 2.1.139 added this command on May 11, 2026. It showed the plugin's component inventory, meaning the list of parts the plugin contains, along with a projected token cost per session. Three days later, version 2.1.142 (May 14, 2026) extended the output to include the LSP servers a plugin provides, and the `/plugin` details pane gained the same LSP information. If you specifically want to see LSP servers listed, you need 2.1.142 or later.